**Implementing an agent's custom tool as a Python function**

Take a Claude Managed Agents agent that declares a custom tool with `"name": "run_tests"` and a `test_path` string input. For the async session tool runner (`client.beta.sessions.events.tool_runner`) to execute it, you write an `async def` whose name matches the declared one and pass it in `tools`. The decorator that makes the function usable there is `beta_async_tool`.

```python
from anthropic import AsyncAnthropic, beta_async_tool

@beta_async_tool
async def run_tests(test_path: str) -> str:
    return "All 42 tests passed."

client = AsyncAnthropic()
runner = client.beta.sessions.events.tool_runner(session.id, tools=[run_tests], max_idle=None)
```